Information presented to an AI agent has to be controlled and cleaned, much as traditional technologies like databases need input sanitization. Attacks can arrive directly, through user input, or indirectly, through external data sources, and Anthropic says defenses must cover both routes. Beyond escalation triggers (conditions requiring human review) and scope limitations, it credits input isolation, constitutional classifiers and limited attack surfaces with greatly lowering the risk. The "Zero Trust for AI Agents" guide titles this phase "Defend against prompt injection."